**Decision guide: choosing a Claude product for life sciences document work**

Anthropic's Claude Science product guide assigns document tasks to three different products. The questions below follow its recommendations.

**Is it a quick query or a conversational draft?** Use Claude Chat, the chat interface at Claude.ai, which runs in the browser, on desktop and on mobile and is meant for all staff. In the guide's examples, a medical writer pressure-tests a mechanism-of-action narrative, and a discovery scientist summarizes a stack of papers before a program review.

**Does the edit happen in place, inside a Microsoft application?** Use Claude for Microsoft 365. Add-ins put Claude inside Word, Outlook, Excel and PowerPoint, while the M365 connector lets it search Outlook, Teams, SharePoint and OneDrive. The guide rates this product best for in-place drafting, redlining and review by medical writing, regulatory and clinical operations staff. A regulatory writer, for instance, can redline a Module 2 summary with tracked changes and turn the gap analysis into a slide without leaving the app.

**Does the job span folders and apps at study or submission level?** Use Claude Cowork, the desktop application for multi-step document projects. The guide's examples are:

- reviewing every site monitoring report in a study folder;
- reconciling a section of the trial master file (TMF);
- drafting a clinical study report (CSR) section from a folder of tables, listings and figures (TLFs);
- checking serious adverse event (SAE) narratives against the protocol and flagging any that meet expedited reporting criteria.